**Adapting a plugin's server definition for managed deployment**

An administrator who reuses a server definition from a plugin's `.mcp.json` file for Claude Desktop on 3P has to change a field name. The plugin file's `type` field is ignored when it appears in a `managedMcpServers` entry, the place where organization-deployed MCP servers are defined. If it is left unchanged, the symptom is an absent server and a reported configuration error. The name that Claude Desktop expects, for every entry except a built-in server, is `transport`:

```json
{
  "name": "ticketing",
  "transport": "http",
  "url": "https://tickets.example.corp/mcp"
}
```